A report of no active worktree session to exit, seen after a non-interactive resume, belonged to Claude Code versions older than v2.1.212. Those versions left the resumed session in the directory it was started from instead of its worktree (the session's separate git checkout). Claude Code now sends a qualifying resumed session back inside the worktree, and Claude can step out again from there. The tool for leaving, usable only when the session has it, is `ExitWorktree`.